**Q: I'm not a developer and I've never used Markdown. Do I have to learn a special syntax to write the instruction part of a Claude skill?**

You don't. Once the frontmatter (the required block holding `name` and `description`) is in place at the top of `SKILL.md`, everything after it is ordinary text that Claude follows when the skill loads. Plain paragraphs work. Markdown, the lightweight markup found in many note-taking apps, lets you add headings, lists, and bold if you want them.

Put your effort into the content. These are useful to include in a custom skill:

- Procedures written out step by step
- Sample inputs with the outputs you expect
- Templates or formatting requirements
- Edge cases Claude should handle